# Worked Example: Verifying and Handling a Zoom Webhook in Express

A server that receives Zoom webhooks checks each request's signature before acting on it. The partner-built Zoom plugin in Anthropic's knowledge-work-plugins repository shows this in an Express example. Its subscription schema lists a `secret_token` string for signature verification, alongside `notification_endpoint_url` (an HTTPS URL string) and `events` (an array of event type strings).

## Checking the signature

```javascript
function verifyWebhookSignature(req, secret) {
  const message = `v0:${req.headers['x-zm-request-timestamp']}:${JSON.stringify(req.body)}`;
  const hashForVerify = crypto
    .createHmac('sha256', secret)
    .update(message)
    .digest('hex');

  const signature = `v0=${hashForVerify}`;
  return signature === req.headers['x-zm-signature'];
}
```

The message joins `v0`, the `x-zm-request-timestamp` header and the stringified body with colons. HMAC-SHA256, keyed by the webhook secret, turns that message into a hex digest. With `v0=` placed in front, the digest must equal the `x-zm-signature` header.

## Routing the event

```javascript
app.post('/zoom/webhook', (req, res) => {
  const WEBHOOK_SECRET = process.env.ZOOM_WEBHOOK_SECRET;

  if (!verifyWebhookSignature(req, WEBHOOK_SECRET)) {
    return res.status(401).send('Unauthorized');
  }

  const { event, payload } = req.body;

  switch (event) {
    case 'meeting.started':
      console.log(`Meeting started: ${payload.object.topic}`);
      break;
    case 'meeting.ended':
      console.log(`Meeting ended: ${payload.object.uuid}`);
      break;
    case 'recording.completed':
      processRecording(payload.object);
      break;
  }

  res.status(200).send('OK');
});
```

The secret comes from the `ZOOM_WEBHOOK_SECRET` environment variable. A failed check ends the request with 401 "Unauthorized". A request that passes is routed by its `event` field and answered with 200 "OK".

Suppose a correctly signed `meeting.started` request arrives. The handler takes `event` and `payload` from the body, finds the details under `payload.object`, and logs the `topic`. For `meeting.ended` it logs the `uuid` instead, and for `recording.completed` it hands the whole `payload.object` to `processRecording`.